**Q: Do I have to wait for the model to finish its whole response before running the tools it asked for?**

No. Anthropic's guide to commerce agents (September 2, 2026) describes eager tool dispatch. Tool arguments stream out of the model like any other tokens, so the harness, the code that runs the agent loop, can execute each tool call as its arguments complete. That call is processed while the model is still streaming other parallel tools or content blocks. The Claude Agent SDK does this by default.

The authors saw eager dispatch take multi-second gaps down to a few hundred milliseconds. For the largest gain, they advise prompting the model to emit its slowest call first.